On the wall of a design-tool startup hangs a chart of how many users from each signup month are still active. The CEO sees lines going down and asks the data analyst what they mean.

The analyst can use the reading guide in the metrics-review skill, part of the product-management plugin in Anthropic's knowledge-work-plugins repository. It says to plot retention curves by cohort, meaning each signup group, and look at the shape. An initial drop-off signals an activation problem. A steady decline signals an engagement problem. Flattening is good, because it shows a stable retained base. Comparing cohorts over time matters too: if newer cohorts retain better than older ones, product improvements are working. The skill also advises segmenting retention by activation behavior, such as users who completed onboarding versus those who did not, or users of a given feature versus non-users.